Short names built from ASCII letters, digits, hyphens, and underscores are the safe choice for Model Context Protocol (MCP) servers in the Claude Messages API's beta MCP connector. `example-mcp` fits that pattern, while `localhost:8080` does not because of its colon. The name appears as `name` in `mcp_servers` and again as `mcp_server_name` in the matching toolset. On Claude Opus 5.6 and Claude Sonnet 5.6, where the API checks server names, following this pattern prevents the 400 error with code `mcp_server_name_invalid`.

```json
{"type": "mcp_toolset", "mcp_server_name": "example-mcp"}
```